**The `description` field of a `SkillVersion`**

`description` is a string field of the `SkillVersion` object returned by the Claude API's Create Skill Version endpoint, `POST /v1/skills/{skill_id}/versions`. It holds the description of the skill version. The value is extracted from the SKILL.md file included in the skill upload, the file that must sit at the root of the upload's top-level directory.